Carlos, a database administrator, wrote a guard script for Claude Code that rejects any shell command containing `DROP TABLE`. It ends with `exit 1`, as his failing scripts always do. In a trial the script fired, and Claude ran the command anyway.

Claude Code hooks, the scripts that run at fixed points in the agentic loop, read exit codes in their own way. Code 2 is a blocking error on almost every event, and standard error is fed back to Claude as context. Any other non-zero code, including 1, is non-blocking: standard error is logged and Claude carries on.

His PreToolUse hook, which fires before the tool call, needs one digit changed:

```bash
echo "Dropping tables is not allowed here." >&2
exit 2
```

A few events, such as Notification and SessionStart, ignore blocking entirely, even with code 2.